Claude for Microsoft 365 was described by one customer, quoted in Anthropic's announcement of the product, as a way to capture how an executive writes. The customer said: “We can instruct Claude to build a style guide from an executive's prior written communications so our EAs can draft their emails in their voice.” EAs are executive assistants. The same customer called this “high-leverage work the team would never have time to set up by hand.”